**The repair-loop pattern in Python**

The repair loop in the Claude Cookbook guide "Content policy enforcement with Claude" is the core of `pipeline.compile_policies`:

```python
for round_no in range(max_repair_rounds + 1):
    doc = _parse_json_reply(claude_reply(messages))
    problems = validate_document(doc, schema, context_schema)
    if not problems:
        return doc, attempts
    messages += [assistant(reply), user("Fix ONLY these problems: " + json.dumps(problems))]
```

Each round parses Claude's reply as a JSON ruleset and validates it against the extraction schema and context schema. A clean document is returned along with `attempts`. Otherwise the reply and a user turn listing the problems are appended to `messages`, and the loop continues within the `max_repair_rounds` limit.